**I'm tidying up a project in Claude Desktop on third-party (3P) and want to delete some old threads that Claude started from the project chat. One of them produced a spreadsheet I still use. Will it vanish with the thread?**

On Claude Desktop 20.3155.0 or later it normally survives. A thread is a task that Claude starts from the project chat for one piece of work. When you delete a thread on the project's page, the app first copies the files that Claude made in that thread to the project's folder, and they stay there.

Read any message that appears before you confirm. If the app can't keep the files, it tells you before it deletes the thread that the files are deleted too. Check your version first, because this copying applies only from 20.3155.0.